**Q: I believe the Anthropic environment data source keeps a separate package list for each package manager instead of one big list. True? And which ones are there?**

True. In the Anthropic Terraform provider's `anthropic_beta_environment` data source, `config.cloud.packages` is the package manager configuration, and it has six read-only List of String attributes naming packages to install: `apt` for Ubuntu/Debian, `cargo` for Rust, `gem` for Ruby, `go` for Go, `npm` for Node.js and `pip` for Python. There is also a `type` String, the package configuration type, whose only available value is "packages".

```hcl
data "anthropic_beta_environment" "example" {
  environment_id = var.environment_id
}

output "python_packages" {
  value = data.anthropic_beta_environment.example.config.cloud.packages.pip
}
```